**The setting is changed, but the site still fails**

Yusuf, a bioinformatics technician, has just changed his settings so that Claude can reach a data repository, and he isn't sure what comes next. He is also puzzled, since he had already opened access to that repository in the old standalone app.

The next step in Claude Science (beta) is to ask Claude again. If Claude still can't reach the site, Yusuf waits a few minutes and starts a new chat.

His earlier setup didn't help because network settings in the Claude Science desktop app, which has closed, don't apply in Claude by themselves. In Claude, the checks are in **Settings > Capabilities** on Pro, Max, and Ultra plans, while Team and Enterprise users ask an Owner.